Reading about a trading firm's results with coding agents, a strategy consultant wanted to know whether they belonged to a longer plan and who ran it. At Optiver the plan is Tech 2030, an internal strategy led by CTO Lance Braunstein. Anthropic's case study on Optiver lists its aims: to give Optiver reusable platforms and faster research, to bring agentic workflows into engineering, research and core operations, and to let engineers turn their ideas into live impact in the markets. These are goals that Optiver is working toward, building on its results with Claude Code in areas such as exchange connectivity. Claude is described as one of the technologies helping Optiver work toward that goal.